**Q: Reading the MCP Apps quickstart server, I see no JSON parser, and the `listen` callback takes an `err`. I remember a busy port just throwing. What's going on?**

Both details are deliberate. The JavaScript server gets its Express app from `createMcpExpressApp()` in `@modelcontextprotocol/sdk/server/express.js` (1.x MCP SDK), which has JSON parsing and localhost protection built in. As for the port, Express 5 reports a taken port to the `app.listen` callback instead of throwing, so the callback checks `err`, logs it and exits. The server listens on `127.0.0.1`, at the `PORT` environment variable or 3000 by default.

```js
import { createMcpExpressApp } from '@modelcontextprotocol/sdk/server/express.js';

const app = createMcpExpressApp();
const PORT = Number(process.env.PORT ?? 3000);
app.listen(PORT, '127.0.0.1', (err) => {
  if (err) { console.error(`failed to listen on ${PORT}: ${err.message}`); process.exit(1); }
  console.log(`quickstart-server listening on http://localhost:${PORT}/mcp`);
});
```